A 404 status after trying to take a workspace off a telemetry destination is what the Claude API sends when that workspace isn't on the destination's list. There is no entry to delete, so the request fails instead of returning the usual 200 confirmation. This is the documented behavior of Remove a Telemetry Destination Workspace, the beta `DELETE` endpoint under `/v1/organizations/telemetry_destinations`.